Your current database isn't removed by a self-hosted Claude Managed Agents restore. It remains on disk until you delete it, next to the database that holds the restored backup. Before starting, get the old release's archive and settings ready and make sure that idle cleanup is turned off. Then confirm the storage requirement that follows from keeping both copies: room for two databases.